Mei teaches an evening programming class in which half the students write Python and half write TypeScript. She wants a first exercise where everyone builds a working AI agent, and she would rather not write the setup instructions herself.

The Claude Agent SDK quickstart suits this class. It walks through building a first working agent in either TypeScript or Python, so both groups can follow it in their own language. Setup steps are part of the guide. The agent that students end up with does a concrete job: it finds bugs in a sample file and fixes them. The quickstart is intended for people who have not yet built anything with the Agent SDK, as a step before a full application.